Within 3 seconds, Zoom needs a response to a webhook delivery. To meet that limit, a server can acknowledge at once and do its event work separately. The production example in `webhook-server.md`, from the Zoom plugin in anthropics/knowledge-work-plugins, calls `res.status(200).send()` immediately and does not wait for the event handler to finish. Each verified event goes to `handleEvent(event, payload)`, with errors trapped by `.catch`, and the call is deferred by wrapping it in `setImmediate`.

```javascript
setImmediate(() => {
  handleEvent(event, payload).catch(error => {
    console.error('Error handling event:', error);
  });
});
```